# Worked Example: Moving a Zoom Meeting After It Is Created

This example follows meeting `93123456789` through the calls shown in the rest-api skill of the Zoom plugin, a partner-built Claude plugin in anthropics/knowledge-work-plugins.

**The create response.** The skill's sample response to creating a meeting has a numeric `id` (`93123456789`) and a separate string `uuid` (`"xyzAbC1234=="`). It also contains `host_id`, `topic`, `type`, `start_time`, `duration`, `timezone`, `created_at` and `settings`. Two links complete it: `join_url`, shaped like `https://zoom.us/j/{id}`, and `start_url`, shaped like `https://zoom.us/s/{id}?zak=...`. In the sample the meeting begins at `2025-03-15T10:00:00Z` with a `duration` of `60`.

**The change.** The numeric `id` goes into the path of a PATCH request:

```bash
curl -X PATCH "https://api.zoom.us/v2/meetings/93123456789" \
  -H "Authorization: Bearer ACCESS_TOKEN" \
  -H "Content-Type: application/json" \
  -d '{
    "topic": "Q1 Planning - Updated",
    "start_time": "2025-03-15T14:00:00Z",
    "duration": 90,
    "settings": {
      "waiting_room": false
    }
  }'
```

The body omits `timezone` and `agenda` because the skill describes PATCH as a partial update: only the fields being changed need to be sent. A body holding nothing but `topic` would be enough to rename the meeting.

**The reply.** On success the PATCH call returns 204 No Content, so there is no JSON body to read. The skill's Node.js `updateMeeting` function reflects this by ending with `return response.status === 204;`.

**The check.** To see the meeting's details afterwards, send a GET to the same path:

```bash
curl "https://api.zoom.us/v2/meetings/93123456789" \
  -H "Authorization: Bearer ACCESS_TOKEN"
```

This call returns JSON whose fields include `topic`, `start_time` and `join_url`.